Microsoft 365 write scopes became grantable through managed configuration in Claude Desktop v1.19367.0 (2026-07-07), for third-party (3P) deployments. Administrators are the ones who grant them. The scopes cover sending mail, editing calendars and files, sending Teams chat, and mailbox settings.